**Q: `aws_region` in the Anthropic Terraform provider: any region I like?**

The choice is constrained, and the rule depends on which AWS-based platform the block targets.

For Claude Platform on AWS (`platform = "aws"`), the value has to be the AWS region of the workspace that you name in `workspace_id`. For Claude Managed Agents on Amazon Bedrock (`platform = "bedrock"`), pick one of the AWS regions where Claude Managed Agents is available.

Leaving it out isn't an option on either platform. Both `aws_region` and `aws_account_id` are required arguments in each case, as in this Bedrock block:

```hcl
provider "anthropic" {
  platform       = "bedrock"
  aws_region     = "us-east-1"
  aws_account_id = "123456789012"
}
```